**Cache breakpoints must be added by the developer**

A cache breakpoint is a marker on a specific block of a Claude API request that tells Claude to cache the processing work up to that point. According to the Claude Academy course "Building with the Claude API", prompt caching is not enabled automatically, and work done on messages is not cached unless a developer manually adds such a breakpoint to a block. The marker is a field on the block:

```json
"cache_control": {"type": "ephemeral"}
```